A stolen connect token, the credential that authenticates the tunnel client, doesn't by itself let anyone read requests through a Claude Enterprise MCP tunnel. One extra secret changes that: with it, the attacker passes as your proxy, Anthropic trusts them, and requests and OAuth tokens become readable despite the TLS session. A private key is such a secret, and it can belong to your certificate authority (CA) or to your server certificate.